Claude has no idea what a private document contains. Take an 800-page financial report with sections such as Executive Summary and Risk Factors: to ask Claude "What risk factors does this company have?", an application built on the Claude API has to get the relevant information from the report to Claude by supplying it in the prompt. Prompts have limits on how much text they can include, which makes large private documents difficult to work with.